**Q: I normally bundle Google API calls into one batch request, but through Claude Tag it gets turned away even though every call inside is harmless. Why?**

The request's form is refused, not its contents. With **Block requests that mint new credentials** on, the default for Google Cloud identities in Claude Tag's federated agent access, Agent Proxy stops these requests before they reach Google:

* HTTP batch requests, meaning a path that starts with `/batch`. Send each call separately instead.
* Any request framed as gRPC, gRPC-Web, or `$rpc`.
* Requests with a form body, such as a `POST` sent as `application/x-www-form-urlencoded` or `multipart/form-data`.
* Requests to Google's OAuth 2.0 token endpoint, `oauth2.googleapis.com/token`.

This is current behavior and may change.